An administrator of an Enterprise organization searches the audit logs for a week of Claude activity in Outlook and finds no entries, although she knows that the finance team uses the add-in daily. She suspects a missed configuration step.

The empty result is expected, because Claude for Outlook is not included in Enterprise audit logs. The place to look is the Compliance API, which is a separate feature from audit logs. For Enterprise organizations that have the Compliance API enabled, Claude for Outlook sessions are included in it. No additional setup is required for this coverage. The Compliance Access Keys that her organization already uses apply to these sessions too, so she does not need new keys for Outlook. The condition to confirm is that the Compliance API is enabled for her organization.